A language-school lesson planner has one error screen that says "Try again" for every failure while a school connects its Claude account. The developer wants to know when the screen should offer a full reset instead.

For Linked billing on Claude Platform (beta), the reset is to unlink the customer and have them link again. Among repeat approvals, where the school's user profile already has a connection, it answers `invalid_grant` from the code exchange in two cases:

- **Same scopes with `offline_access`:** The school approved `billing:attribution offline_access` again. The connection stays as it was, and unlinking and relinking is how the app gets new OAuth tokens.
- **Failed change of scopes:** An earlier exchange failed with a 5xx response, the school approved the new scopes again, and that exchange returned `invalid_grant`. Requests billed to the school are refused until a new exchange succeeds.